**Glossary for Claude API cache diagnostics**

**Cache diagnostics.** A stable Claude API feature for investigating prompt cache misses that you did not expect. It sets two consecutive requests side by side and reports where their prompt prefix diverged, which lets you repair the actual cause rather than guess at it.

**Point of divergence.** The place where the newer request first stops matching the older one. It falls in one of four areas: the model, the system prompt, the tools, or the message history. The response describes the first such point.

**Fingerprint.** The compact record that stands in for a request during comparison. It holds hashes and token-count estimates only, and it never holds raw prompt content. The API retains it for a limited time, confines it to your organization and workspace, and uses it for nothing else.

**`diagnostics.previous_message_id`.** The request field that carries an earlier response's `id`. Setting it prompts the API to rebuild a fingerprint for the incoming request and compare that with the fingerprint it stored earlier.

**`diagnostics` (on the response).** The object that the API attaches after making that comparison, describing where the two requests first differ.

**Structural comparison.** The kind of check that the feature performs. It concerns the makeup of the two requests and is independent of whether the prompt cache hit. The result therefore cannot tell you on its own that cached tokens were read.

**`usage.cache_read_input_tokens`.** The usage field to read alongside the `diagnostics` result. The usage number shows whether the cache was read, and the diagnostics object shows whether and where the request changed.